**Q: When `deployment_run.succeeded` arrives, the agent's scheduled job is finished and I can grab the results, right?**

Not yet. In Claude Managed Agents, `deployment_run.succeeded` means only that the scheduled run created its session. To follow the actual work, fetch the deployment run using `data.deployment_run_id` from the payload, read its `session_id`, and then subscribe to the session events.

The failure event is defined the same way. `deployment_run.failed` means that the scheduled run did not create a session, so there is no session to look at. Fetch the deployment run and read `error.type` and `error.message` to learn what went wrong.

Both webhooks answer one question, which is whether a session was created. The session's end is reported by `session.status_terminated`, on completion or on error.